SigV4 credentials for Claude Platform on AWS are AWS credentials, set up by a method that the SDK supports for Signature Version 4 signing. The AWS default credential provider chain includes:

- the variables `AWS_ACCESS_KEY_ID`, `AWS_SECRET_ACCESS_KEY` and `AWS_SESSION_TOKEN`
- the shared credentials file, `~/.aws/credentials`
- the shared config file, `~/.aws/config`, including SSO and `credential_process`
- web identity via `AWS_WEB_IDENTITY_TOKEN_FILE` and `AWS_ROLE_ARN`, for IRSA and GitHub Actions
- ECS container credentials
- the EC2 instance metadata service (IMDS)